Before announcing anything, Ingrid wants proof that people on an older Claude Code will be offered release 1.4.0 of her `deploy-helper` plugin, since the newest release's `engines` range (the Claude Code versions it supports) excludes them. She has tagged her releases and can now test the earlier-release setup in four steps.

1. Install a Claude Code version, v2.1.323 or later, that the earlier release supports and the newest doesn't.
2. Add the marketplace from its git host.
3. With the plugin not yet installed, run the install in the shell:

```bash
claude plugin install deploy-helper@your-marketplace
```

4. Look for text such as `Installed 1.4.0, the newest that works on your version`.

That message shows that Claude Code chose the earlier compatible release.